**Q: Reviewing a pull request that sets up cloud environments for our Claude agent. There's a constant for the beta header value and I want to confirm the string is right. What should it be?**

It should read exactly `managed-agents-2026-04-01`. That is the beta header value the Claude Managed Agents API requires for cloud environments, which are the `type: cloud` configurations defining the sandbox your agent runs in.

When you check the constant, look for the `managed-agents-` prefix followed by the date `2026-04-01`. It is the only value listed as required for cloud sandboxes. The feature is in beta on every model, so the constant doesn't need to vary by model.